**What will I see for each individual meeting in the Common Room weekly brief?**

The output template of the Common Room plugin's `weekly-prep-brief` skill heads each entry with the company name and time. Below that come the attendees, with names and titles, and the meeting type, such as Discovery, QBR, Renewal or Expansion. Claude is to say so if the type was inferred. The remaining parts are:

- **Company Snapshot:** 4–5 bullets on account status, top signals and recent activity.
- **Attendee Profiles:** 2–3 bullets per person on signals, persona and conversation angle.
- **Top Signals This Week:** the 2–3 most relevant for that call.
- **This Week's News:** only if notable news was found.
- **Recommended Objectives:** 1–2 sentences on what to accomplish.